**The approved ceiling and the numbers behind it**

The approved ceiling is the total spend a user accepts for an eval hill-climb loop on a Claude-powered app. It rests on a round count, a rep count and a case count, and those must be what actually runs. By default every round uses the same set of cases; the set is never silently cut to fit the budget. Should reps or the data split later lift the total above the ceiling, raise it with the user before proceeding.